**Which container ran a Skill, and when it expires**

Two pieces of information about the execution environment come back with a Claude Messages API response that used Agent Skills (folders of instructions, scripts and resources run by the code execution tool). One identifies the container, which lets later messages reuse it. The other is a timestamp for the container's expiration. Both sit on the response's `container` object, under the names `id` and `expires_at`.